**I assumed the audit feed would at least list environment variable names with the values masked. Does it, and what about installed packages?**

It gives counts only. In the Compliance API feed at `GET /v1/compliance/activities`, the `anthropic_cloud` config (the summary for an environment hosted by Anthropic) never records variable names, variable values or package specs.

Two numeric fields appear instead. `num_environment_variables` is the number of environment variables set. `num_packages` is the number of distinct package specs to install, counted across every package manager, so it is one total with no breakdown per manager. From these you can tell how many variables an environment set, but not which ones. Both fields are optional and may be absent on activities recorded before they were introduced.